Freeing creative professionals for higher-value tasks was the goal behind a set of planned extensions to how one digital asset management provider uses Claude. The plans covered social media content generation, AI-assisted tools for creative collaboration, and search interfaces that would be more intuitive and conversational. Anthropic's case study describes these as future intentions of Wedia, which already used Claude for image metadata and multilingual descriptions.